Parts orders at an auto repair chain go through a desktop form, and a TypeScript developer wants Claude to fill in part numbers and press Tab between fields. She is adding keyboard support to her desktop driver and needs the right method names.

On `BetaAbstractComputerToolset20260801`, the beta computer toolset class in the Anthropic TypeScript SDK, the `type` tool is spelled `type_`, with a trailing underscore. It receives a `BetaComputerTypeInput`, and `input.text` is the text to enter. The `key` method receives a `BetaComputerKeyInput`. Implementing either one makes the constructor raise a configuration error unless she passes a `confirm` callable or turns those tools off with `configs`. `this.display` is her own wrapper.

```typescript
protected override async type_(
  ctx: BetaToolsetCallContext,
  input: BetaComputerTypeInput
): Promise<void> {
  await this.display.type(input.text);
}

protected override async key(
  ctx: BetaToolsetCallContext,
  input: BetaComputerKeyInput
): Promise<void> {
  await this.display.press(input.text, input.repeat ?? 1);
}
```